A startup's VP of engineering wants his team's know-how to stop living in a few people's heads, and he is curious how far another company has taken AI coding tools.

Anthropic's case study on the cybersecurity startup Artemis says the company uses Claude to build its product as well as inside it. According to the case study, 100% of Artemis engineers work with Claude Code as a core part of their development workflow. Over 300 custom Claude skills encode the team's operational playbook, ranging from creating new detectors to managing infrastructure and reviewing code. Internal tools become product features. The case study calls this a flywheel between engineering velocity and product capability, and says the engineering team ships faster the more it builds.